**Q: I assumed headless Claude Code runs already used `--bare` automatically. Can I leave the flag off?**

Not yet. `--bare` is currently opt-in, so `claude -p` only gets the roughly 10× faster startup when you pass the flag. Without it, `claude -p` follows the default it shares with the TypeScript and Python SDKs and goes looking for local `CLAUDE.md` files, settings and MCPs. The Claude Code team describes that default as a design oversight dating from when the SDK was first built, and says a future version will switch the default to `--bare`. Until that happens, keep the flag in your commands, and specify what the run needs with flags like `--system-prompt`, `--mcp-config` and `--settings`.